A marketing-copy tool needs to send the Claude API a value that the typed method signature doesn't list. The developer is also considering a form where end users type arbitrary key-value pairs that get forwarded with the request.

The Anthropic Python SDK handles the first need with three request options: `extra_query`, `extra_body`, and `extra_headers`. They send an extra or undocumented parameter explicitly. Here `my_param` is a placeholder name:

```python
from anthropic import Anthropic

client = Anthropic()

client.messages.create(
    max_tokens=1024,
    messages=[{"role": "user", "content": "Write a slogan"}],
    model="claude-opus-5-6",
    extra_body={"my_param": True},
)
```

The user-facing form is a security problem. When an `extra_` parameter shares its name with a documented parameter, the `extra_` value overrides it, so forwarded user input could replace what the app set. These options should receive trusted input data only.